Trying to notice when a different model takes over, the developer of a genealogy research chat searches each text fragment for a telltale change and finds none. The Python backend streams from the Claude API with server-side fallback, the beta (header `server-side-fallback-2026-07-01`) that retries a refused request on another model inside one call.

The signal is not in the text fragments. A handover partway through arrives as a content block of type `fallback`, which has no deltas, so the place to look is the `content_block_start` case of the stream loop:

```python
case "content_block_start":
    block = event.content_block
    if block.type == "fallback":
        model = block.to.model
```

`block.to.model` is the model taking over. The `model` variable should first be set from `event.message.model` in `message_start`, because that event already names the fallback model after a refusal before any output or with sticky routing.